Two projects share one developer at a recycling-depot operator. An older agent logs weighbridge tickets using `computer_20251124`, and a new one will fill in haulage sheets from scratch. She wonders whether each needs its own design for passing work between Claude and the virtual desktop.

Both rest on the agent loop, the core of Claude's computer use tool. It is the program that handles communication between Claude and the environment. Claude requests tool actions, her application runs them, and the results, such as screenshots and command outputs, are returned to Claude. The cycle repeats without user input until Claude answers with no tool request.

Anthropic's guidance for implementing computer use with `computer_toolset_20260801` applies equally to new integrations and to ones migrated from `computer_20251124`. The older agent needs the migration steps first, and from then on both follow the same loop.